Building a genuine collaborative relationship with AI calls for a more sophisticated understanding than many students bring with them. An instructor can expect that gap, according to the Teaching AI Fluency course on Claude Academy, and should help students develop the fuller view. The course has a short label for the narrower idea that students often have in mind at the outset: "prompt tricks".